# How to upload a new Plugin to a Claude Enterprise organization

The Plugins API creates an organization-owned Plugin and its first version from one `multipart/form-data` upload to `POST /v1/organizations/plugins`. It serves Claude Enterprise organizations only. Claude Platform (Claude Console) organizations and organizations with HIPAA readiness enabled cannot use it.

**1. Get the credential.** You need an Admin API key with the `write:plugins` scope.

**2. Send the files.**

```bash
curl https://api.anthropic.com/v1/organizations/plugins \
    -H 'Content-Type: multipart/form-data' \
    -H 'anthropic-version: 2026-10-21' \
    -H "Authorization: Bearer $ANTHROPIC_API_KEY" \
    -F 'files[]=@/path/to/file'
```

The file can be a single `.zip` or `.plugin` archive, and it must contain the manifest, `.claude-plugin/plugin.json`. The header `anthropic-beta: ce-plugins-2026-09-01` is optional, but a request that omits it has to send `anthropic-version`.

**3. Keep the charset simple.** The `Content-Type` above names no charset, which is accepted. If your HTTP client adds one, it must be UTF-8, ISO-8859-1 or US-ASCII. Any other value fails with HTTP 400 and the error code `unsupported_charset`.

**4. Check the result.** Success is HTTP 200 with an object whose `type` is `"plugin"`. Its other fields are `id`, `components`, `content_scan`, `created_at`, `created_by`, `description`, `display_name`, `latest_version_id`, `manifest_version`, `marketplace_id`, `name`, `organization_installation_preference`, `organization_installation_preference_inherited`, `owner`, `reach`, `served_version_id`, `served_version_pinned` and `updated_at`.

**5. Save the right IDs.** Prefixes help tell them apart. In a sample response the Plugin is `plugin_01JyHfbRkZvD1gW7oTqXc3Ne`, its marketplace is `marketplace_01HxQ3v9KpZ2mTn8RwLc4Ys7`, both version fields start with `pluginver_`, and the creating member's `user_id` starts with `user_`.